The Anthropic Go SDK is Anthropic's library for calling the Claude API from applications written in Go. It supports context-based cancellation, meaning that calls take a Go context, and it is configured through functional options, which are function values such as `option.WithAPIKey(...)` passed to the client constructor. The minimum toolchain for the library is Go 1.25, and later versions also qualify.